**The `Configured` field and the reconfigure procedure**

`Configured` is the date field in the `## Plant context` block, the plant profile used by the Claude for Manufacturing plugin. Updating it is one of the steps of a reconfigure, meaning a change to an existing profile. The onboarding skill's contract, `config-profile.md`, gives Claude the procedure: "Show the current value and the proposed value side by side, change only what the user confirms, and update `Configured`." In the contract's example profile the field reads:

```markdown
- **Configured:** 2026-09-08
```